**No "previous value" in a Claude Tag rule update**

*I assumed `ccr_agent_proxy_rule_updated` would carry old and new values side by side. How do I build a diff for a Bundle's domain entry?*

You build it from two Activity Feed events. The update shows the entry only in its new state, so find the most recent earlier event with the same `rule_id` and compare fields such as `hosts`, `ports`, `methods` and `action`.

The diff has a blind spot: rewording a path pattern or path prefix doesn't show up. If your organization uses a customer-managed encryption key, or couldn't be checked for one, fields like `hosts` and `methods` are empty whatever changed. Edits made while the Compliance API was off have no event at all. The Claude Tag API is a beta for Claude Enterprise organizations only.